**Claude Opus 5.6 on Microsoft Foundry**

Claude Opus 5.6 supports adaptive thinking, the mode in which Claude decides per request whether to reason and for how long, through the Messages API on Microsoft Foundry (hosted on Anthropic). It is missing from the adaptive thinking list for Microsoft Foundry (hosted on Azure), whose Opus entries are limited to Claude Opus 5.5, Claude Opus 5, and Claude Opus 4.8. A Foundry team that has settled on Claude Opus 5.6 should therefore look at the Anthropic-hosted option.